A research lab's systems manager, Noor, has inherited a Google Cloud setup with one organization, a few folders, and many projects. She needs to bring it under the lab's backup platform and does not know whether her predecessor had started.

The Eon plugin in the Claude marketplace includes `gcp-onboarding`, a skill that guides users through onboarding their GCP cloud accounts to the Eon platform. The listing says that its coverage includes viewing existing connections, preparing the GCP environment, and connecting organizations, folders, or projects.

Viewing existing connections addresses Noor's first doubt, since it shows what was linked before. Preparing the GCP environment is also covered, so the setup on the Google side is part of the guidance. Because the skill deals with organizations, folders, and projects, it covers all three levels of the structure that she inherited.